A custom tool that runs after its call was refused defeats the point of refusing it. In Claude Managed Agents, a Go application can end up in that position through an outdated dependency, since older Go SDK versions ship a tool runner that can execute a denied call. The component affected is the session tool runner, the helper built by `client.Beta.Sessions.Events.NewToolRunner` to run custom tools on the application's behalf. Keep `github.com/anthropics/anthropic-sdk-go/v2` on its newest release whenever that helper is in use.